The model router (beta) changes how default models work in a Claude Enterprise organization. Once it is turned on, Auto becomes the default in the unified Claude experience for members who have it, taking the place of both the organization default model and any custom role default model. The change is limited to that experience: the default model an admin configured continues to apply in other products, such as Claude Code.